Existing MagicSchool documents, Resource Library items, chat history, student data, classroom data, connected school systems and district knowledge all stay out of reach when Claude is connected to MagicSchool through the marketplace listing MagicSchool AI: none of them can be read, searched, retrieved or exported. Content travels only inward, as new material the user picks to save. That import-only design belongs to the MagicSchool Connector.